One ticket remains on a climbing gym chain's board: undo the temporary `0` that protected session files when the class-scheduling agents' database was restored.

In self-hosted Claude Managed Agents, the workspace retention value goes back only after the usual limit has passed since the restore, and on some older releases only after upgrading again too. Sessions idle for longer then lose `/workspace`, so the idle time of unpaused sessions is reset first.

On Docker Compose, the noted `CMA_SANDBOX_WORKSPACE_KEEP` returns to the running release's `.env`; if none was noted, the setting is removed so that the default applies. Applying it with `docker compose up --build -d` stops running sandboxes. The terminal must not have that variable, `ANTHROPIC_API_KEY`, `ANTHROPIC_AUTH_TOKEN` or `ANTHROPIC_BASE_URL` set.

On Kubernetes, `helm upgrade` on the sandbox chart applies a noted `dispatcher.retentionDays`. With none noted, `0` is the default and stays.